Priya runs internal tooling at a logistics company and keeps a spreadsheet of the Slack channels where Claude has been configured. It goes stale every week, because colleagues set up new channels without telling her. She can replace it with a script that calls List Slack Channels, an endpoint in the Claude Tag part of the Claude API's beta organization API:

```
GET /v1/organizations/claude_tag/slack_channels
```

Each call covers one Slack workspace, named in the required `slack_workspace_id` query parameter. The response lists that workspace's set-up channels, newest first by `created_at`, so the most recently created entries appear at the top of the first page. If her company uses two workspaces, the script makes a separate request for each. Channels that are not set up do not appear.